**Row and column tools in the Smartsheet connector**

The Smartsheet connector for Claude has three tools for editing the rows of a sheet and four for managing its columns. Rows are added, changed and removed with `add_rows`, `update_rows` and `delete_rows`. Columns are retrieved with `get_columns`, added with `add_columns`, changed with `update_column` and removed with `delete_column`. The last two column tools have singular names, whereas every row tool name is plural.